**Q: I'm wiring the Anthropic Terraform provider into our CI pipeline with workload identity federation. My plan is to export the federation environment variables in the job. That's the recommended way, isn't it?**

Not for CI. The provider does read three variables for workload identity federation: `ANTHROPIC_FEDERATION_RULE_ID`, `ANTHROPIC_ORGANIZATION_ID`, and `ANTHROPIC_IDENTITY_TOKEN_FILE`. However, the provider's docs say that in CI you should use a federation profile instead of these variables.

The variables also sit fifth in the credential order with the default `platform`. Credentials in the provider block, `ANTHROPIC_API_KEY`, `ANTHROPIC_AUTH_TOKEN`, and the `ant` CLI profile named by `ANTHROPIC_PROFILE` all take precedence over them when set.